**Q: I assumed that anything my Claude Code mod sends through `$.model.complete` would pick up the project's CLAUDE.md, since it runs inside the session. The model seems to know nothing about the repo, though. Bug?**

That's the expected behavior. When a mod passes `$.model.complete` a text `prompt` and uses neither the `tools` nor the `from` option, the request contains only these parts:

- **Model:** the `model` that you pass.
- **System prompt:** a short attribution block that Claude Code adds, followed by your `system` text if you pass one.
- **Messages:** a single user message holding your `prompt`.

CLAUDE.md and other project context are not included, and the request has no tools. If the job needs the project context, use `$.model.fork({ prompt })`, which includes it as in the conversation's last request.